Some organizations may be rejected when a Common Room segment of attributed accounts is being filled, and the user is meant to hear about them. Once the additions are done, Claude reports both sides: the items that went in, and any that were turned away along with why. This report is the last instruction in Step 6, "Save the result as a segment", of the roi-attribution skill, which belongs to the partner-built Common Room plugin in Anthropic's knowledge-work-plugins repository.